Keeping a tool's schema and its implementation in one object is how the Anthropic TypeScript SDK sets up a Zod-based tool for the Claude API. The object pairs a name and description with an input schema and a function that gets the input and may return a string.

```typescript
import { betaZodTool } from "@anthropic-ai/sdk/helpers/beta/zod";
import { z } from "zod";

const anthropic = new Anthropic();

const weatherTool = betaZodTool({
  name: "get_weather",
  description: "Get the current weather in a given location",
  inputSchema: z.object({ location: z.string() }),
  run: (input) => {
    return `It is foggy in ${input.location}`;
  }
});

const finalMessage = await anthropic.beta.messages.toolRunner({
  model: "claude-opus-5-6",
  max_tokens: 1000,
  messages: [{ role: "user", content: "Is it foggy in San Francisco?" }],
  tools: [weatherTool]
});
```

The beta helper that builds such an object is `betaZodTool`.